Several seconds into a simulated network failure, a developer's terminal has gone quiet and his finger is hovering over Ctrl-C. He is testing the claude-agent-sdk-python download script with a fake `curl` that always fails, and he suspects it has frozen.

It is most likely waiting. The repository's `verify` skill warns that the retry path of `download_cli.py` really sleeps: first a jitter of up to 5s, then 2s + 4s. A full three-attempt run takes about 10 seconds. This path is what runs when the stub `curl` is given `CURL_EXIT=22`, which simulates a genuine transient failure. The skill's advice is to budget for that time rather than assume a hang, so he lets the run finish and then reads the `$MARKER` file, where the stub logged each call.